`global.anthropic.claude-mythos-5-2` is the model ID of Claude Mythos 5.2 on Amazon Bedrock (bedrock-runtime). It is the shorter ID `claude-mythos-5-2` with `global.anthropic.` placed in front. Bedrock is the only platform that uses this longer form. The Claude API, Microsoft Foundry, Claude Models on Google Cloud (Google managed) and Claude Models on Google Cloud (Anthropic managed) all identify the model by the unprefixed string. Either ID selects a model that only verified organizations can access.